**Q: Where is Claude supposed to save the two HTML files for a check so the teacher receives them? Would /tmp do?**

Saving only to `/tmp` would fail. The k12-check-for-understanding skill in anthropics/k12-teacher-skills says the runtime delivers from `$OUTPUT_DIR`, so a file written only to `/tmp` never reaches the teacher. Claude is told to create the directory first:

```bash
mkdir -p "$OUTPUT_DIR"
```

It then writes both documents there, for example `"$OUTPUT_DIR"/cfu_equivalent-fractions_student.html` and the matching `_teacher.html`. After writing, Claude lists the directory and confirms that both files are present and non-trivial.

There is a fallback for an environment with no `$OUTPUT_DIR`. In that case the skill has Claude present the student and teacher documents inline in its reply, clearly separated from each other.